A newer model running at lower effort can match or beat an older model running at higher effort, where effort means how much the model reasons, checks, and explores before it responds. Three teams saw this when comparing Claude Opus 5.5 with Claude Opus 5 in their own evals. Anthropic's "How to evaluate new models" names them as Optiver, Deloitte, and Factory.